Context editing has two different data handling statuses on Claude Platform. For zero data retention (ZDR) it is eligible, and restrictions apply to Covered Models. For HIPAA it is not eligible. The feature itself is a beta capability of the Messages API, enabled with the header `context-management-2025-06-27`, that clears tool results and thinking blocks from conversation history.